**Skipping screenshot support in a browser executor**

*Since Claude Sonnet 5.5 can target elements by reference, like `ref_3`, could my executor implement only reference-based actions?*

That would leave gaps. In the browser use tool (`browser_toolset_20260801`), element references, the handles that identify elements on a page, are best-effort. Highly dynamic pages might not expose stable ones: virtualized lists, canvas-rendered interfaces and pages that re-render on scroll are typical cases. On such pages Claude Sonnet 5.5, like the other supported models, falls back to taking screenshots and clicking at coordinates. Your executor should handle `screenshot` calls and coordinate-based clicks so those pages remain usable.